**A conversation with a new organization admin about Claude Platform keys**

A developer who had just become an organization admin in the Claude Console sat down with a colleague.

"I have an Admin API key now," she said. "Can I use it to send a test message to Claude?"

He said no. An Admin API key is unable to call Claude. Its job is the APIs that manage and report on an organization, such as the Admin API and the Compliance API.

"So what do I send a message with?"

"If you want a key, a Developer API key," he answered. "Messages, Files, Managed Agents, and the other APIs that call Claude work with that one. There are different types, personal keys and service account keys for example."

She looked through the Console and said she saw nothing with that name. He pointed her to the **API keys** page. The Console drops the word "Developer" and calls each of these an "API key".

"Are there more kinds?"

"Two kinds, Developer and Admin, and each name describes the key's main job. Either one is a secret that you create and then send along with every request."

She mentioned that the CI team had asked her about Workload Identity Federation (WIF), which lets CI jobs, servers, and clusters call the API with short-lived tokens. He explained why the request had come to her: an organization admin is the one who sets WIF up, in the Claude Console. The first step was to find out which identity provider the team used, meaning the service that gives their jobs a signed token saying what they are. Then she would follow the setup guide for that provider. Their pipelines ran on GitHub Actions, which has a guide of its own.